**Two ways for Claude to wait in Claude Code: sleeping versus the Monitor tool**

A build or a deploy takes time to finish, and Claude needs some way to wait for it. Two approaches can be compared.

| | Sleeping and checking back | The Monitor tool |
|---|---|---|
| How the wait happens | Claude sleeps, then looks at the result | A command runs in the background |
| How Claude learns of progress | By checking back after the sleep | Each output line is fed back to Claude |
| When Claude responds | After the sleep ends | When something happens |

Take a deploy as an example. With the first approach, Claude pauses, checks on the deploy, and pauses again if it has not finished. With Monitor, a background command reports its output line by line, so Claude follows the logs and status as they change and can act when an event appears, without the cycle of sleeping and checking back.

The two approaches are not equally available everywhere. In Claude Code 2.1.310 or later, long foreground sleeps are blocked on Amazon Bedrock, on Google Cloud, on Microsoft Foundry, and in configurations where telemetry or nonessential traffic is disabled. Anthropic's changelog announced Monitor support for these same setups, so Claude can use Monitor there to wait on a build or a deploy.